Lena, who builds data tooling, has Claude Code installed in her GitLab job and now needs the lines that hand it a task, choose its tools and still work when nobody supplies instructions. The quick-setup job for Claude Code in GitLab CI/CD (currently in beta) provides them:

```yaml
  script:
    - /bin/gitlab-mcp-server || true
    - >
      claude
      -p "Task: ${AI_FLOW_INPUT:-'Review this MR and implement the requested changes'}"
      --permission-mode acceptEdits
      --allowedTools "Bash Read Edit Write mcp__gitlab"
      --debug
```

The `-p` prompt takes its task from the `AI_FLOW_INPUT` variable and falls back to reviewing the merge request (MR) and implementing the requested changes. The permission mode is `acceptEdits`, the allowed tools are `Bash`, `Read`, `Edit`, `Write` and `mcp__gitlab`, and `--debug` is on. The `/bin/gitlab-mcp-server || true` line is optional and starts a GitLab MCP server if Lena's setup provides one.